**Q: Prerequisites for the Commit Commands Plugin?**

Anthropic's Commit Commands Plugin for Claude Code has two general requirements: Git must be installed and configured, and you must be working in a git repository that has a remote. The `/commit-push-pr` command, which commits, pushes and opens a pull request, adds two more. The GitHub CLI, whose command is `gh`, must be both installed and authenticated, because the pull request is created with `gh pr create`. The repository must also have a remote named `origin`, which is where the branch gets pushed. If pull request creation fails, the plugin's README suggests installing the CLI (the first command below is for macOS) and authenticating:

```bash
brew install gh
gh auth login
```